Four things are frozen once you finish creating storage for Enterprise Frontier Safeguards (beta) in your own Amazon S3 account: the bucket, the bucket policy, the policy on the bucket's KMS key, and the IAM roles that give Anthropic access. Plan your later infrastructure work around this rule, since a modification that Anthropic's checks discover makes those checks fail. A single adjustment remains permitted after creation, which is giving `ReviewExpiryDays` a value.